# Incident review: a Compliance API job that failed twice in one morning

**Background.** A scheduled job polls the Claude Compliance API's Activity Feed (`GET /v1/compliance/activities`) with a Compliance Access Key, the `sk-ant-api01-...` credential, sent in `x-api-key`.

**First failure.** Every request began returning status 401 with this body:

```json
{
  "error": {
    "type": "authentication_error",
    "message": "API key has been deactivated."
  }
}
```

The on-call engineer first suspected missing permissions. That theory did not fit, because a working key with the wrong scopes gets 403 Forbidden. A 401 says that the key presented did not authenticate at all.

**Second failure.** To prepare for a replacement, the engineer removed the secret from the job's configuration. The next run sent no key and received a 404, which was misread as a wrong URL. The Compliance API answers a keyless request, or one with a key of some other type, with a 404 (Request not authenticated) on all endpoints apart from organization settings and Security posture.

**Resolution.** The deactivation message is the same for a disabled key and a deleted one. This key had been disabled during a cleanup, so it was turned back on from the API settings page in claude.ai (`claude.ai/admin-settings/api-access`) and the secret was restored to the job. Had it been deleted, it could not have been recovered, and a new key would have been required.

**Runbook additions.**

* Console Admin API keys (`sk-ant-admin01-...`) are re-enabled elsewhere, at `platform.claude.com/keys/admin-keys`.
* Under Centralized Management, a parent organization owner re-enables a key that works across all organizations, using `admin.claude.com/api-keys`.
* On an unexpected 404, confirm that a key of the right type was sent.